Google Play handles Claude plan upgrades in its own way. A subscriber who signed up through Google Play is charged the full price of the new plan at the time of the upgrade, for example when moving to Claude Max. The unused value of the previous plan is converted into extra days on the new plan, so the renewal date lands a few days later than a full month.